**A contractor with too much email**

Dana runs a small roofing business and comes back from job sites to an inbox full of messages from suppliers and homeowners. She has two recurring problems. Finding an old message takes too long, and she wants her replies to sound like her rather than like a template.

Fyxer, a plugin listed in the Claude marketplace, addresses both. Its listing sums it up as "Search your inbox, and draft replies in your voice." The first half matches her need to locate a message. The second half matches her need for email replies written the way she writes.

To get it, Dana opens the Fyxer page at https://claude.com/marketplace/plugins/fyxer and selects "Add to Claude," which opens in a new tab.